`<state>.json` is the per-state config written by the state Medicaid policy crawl in the fraud-detection skill of Anthropic's healthcare plugin. Its filename uses the lowercase 2-letter state code, it sits as a sibling of `ny.json`, and it copies the shape of `ny.json`. The fields are:

```
name
kind:"state-policy"
state
index
fetchVia
out:"policy/<st>"
docs:[{title, detector, url, pp}]
```